**Deno and `isolated-vm` as JavaScript sandboxes for MCP code mode**

Deno and `isolated-vm` are example runtimes for sandboxing JavaScript in Model Context Protocol (MCP) programmatic tool calling, the pattern (also called code mode) in which a model writes code that calls MCP tools. They are based on V8 and offer fine-grained permissions, and a host can disable every permission for full lockdown. The host language listed for them is Rust, Node or CLI. MCP's client best practices give them as examples rather than endorsements, so their maturity should be checked against the use case.